Two puzzling results in Claude Enterprise Inference hooks share one cause. In the first, a member holds an excluded role, yet their requests keep reaching the AI security server. In the second, **Only selected roles** is active and a member holds a selected role, yet nothing of theirs is inspected. Both happen when the member is set to a role like **Owner** or **User**, because assigned roles are honored only for members set to **Custom roles**.